**Does Anthropic make its own gateway for Claude Code, or do we have to buy one? And which backends can it reach?**

Anthropic offers one called Claude apps gateway. It is self-hosted, so your organization runs it as the proxy between Claude Code and a model provider, and it comes included in the `claude` binary. For the upstream, meaning the provider that receives the forwarded requests, it supports five options: Amazon Bedrock, Claude Platform on AWS, Google Cloud, Microsoft Foundry and the Anthropic API. Organizations that already operate an LLM gateway or API gateway can use that product with Claude Code as an alternative.